# How to Prepare Inputs for the returns-analysis Skill

The returns-analysis skill in Anthropic's anthropics/financial-services repository models private equity returns. It tells Claude to ask for the deal inputs or extract them from prior analysis, so these are the figures to have ready. EBITDA means earnings before interest, taxes, depreciation and amortization, and EV means enterprise value.

**Entry.** Supply entry EBITDA, either last twelve months (LTM) or next twelve months (NTM), along with the entry multiple (EV / EBITDA), enterprise value, net debt at close, the equity check size, and transaction fees and expenses.

**Financing.** Describe senior debt by its multiple of EBITDA, rate and amortization. Add subordinated or mezzanine debt if there is any, total leverage at entry (x EBITDA) and the equity contribution.

**Operations.** Give the annual revenue growth rate, the EBITDA margin trajectory, capex as a percentage of revenue, working capital changes and the debt paydown schedule.

**Exit.** State the hold period in years and the exit multiple (EV / EBITDA). Exit EBITDA is calculated from the growth assumptions.

The skill's notes flag further items that are worth raising at this stage:

- Management rollover and co-invest change the equity check, so Claude is told to ask about them if relevant.
- Planned dividend recaps or interim distributions should be included, because they significantly affect the internal rate of return (IRR).
- Transaction costs, which the skill puts at typically 2–4% of EV, reduce Day 1 equity value.
- Tax considerations, such as an asset versus a stock deal or a 338(h)(10) election, can materially affect after-tax returns.

Where fees and carry apply, expect Claude to show returns both gross and net of them.